`--policy file://key-policy.json` is the AWS CLI option that attaches a saved key policy while creating an AWS KMS key for Claude customer-managed encryption keys (CMEK). The policy file is saved first, and the full command is:

```bash
aws kms create-key \
  --region <REGION> \
  --description "Anthropic CMEK" \
  --key-usage ENCRYPT_DECRYPT \
  --policy file://key-policy.json
```

`<REGION>` is swapped for the region where the key will live.